**Tool results, thinking and cache validity**

Tool results are the outputs an application returns to Claude in a user message after running a requested tool. With thinking and prompt caching used together on the Claude API, the cache remains valid as long as the user messages consist of tool results only. The thinking blocks that were cached alongside earlier content stay in the cached prefix. User content of any other kind is a separate case, and its effect on the cache depends on the model.